# Per-user and per-connector metrics compared: Claude API beta organization Analytics

Two families of daily metrics objects run side by side in the beta organization Analytics API. One family describes a single user on a given day, and the other describes a single connector on a given day.

| Activity | For one user | For one connector |
|---|---|---|
| Claude.ai | `BetaAnalyticsChatMetrics` | `BetaAnalyticsConnectorChatMetrics` |
| Claude Code | `BetaAnalyticsClaudeCodeMetrics` | `BetaAnalyticsConnectorClaudeCodeMetrics` |
| Chat and Cowork unified | `BetaAnalyticsChatCoworkUnifiedMetrics` | `BetaAnalyticsConnectorChatCoworkUnifiedMetrics` |

**Where they match.** Both unified objects are divided into `chat` and `sessions`. For a user, `chat` holds chat activity and `sessions` holds Cowork session activity. For a connector, `chat` holds its use in chat conversations and `sessions` holds its use in Cowork sessions.

Each side also has two narrower types, limited to what was recorded while members had Chat and Cowork unified turned on. On the user side these are `BetaAnalyticsChatCoworkUnifiedChatMetrics` and `BetaAnalyticsChatCoworkUnifiedSessionsMetrics`. The connector counterparts are `BetaAnalyticsConnectorChatCoworkUnifiedChatMetrics` and `BetaAnalyticsConnectorChatCoworkUnifiedSessionsMetrics`.

**Types outside the table.** The user family includes `BetaAnalyticsClaudeTagMetrics`, which covers Claude Tag activity for a single linked user on a given day. The connector family includes `BetaAnalyticsConnectorCoworkMetrics` for one connector's Cowork activity on a given day, along with `BetaAnalyticsConnectorActivity`, the object for per-connector activity data for a given day.